**Do Compliance API cursors belong to the key that fetched them?**

No, they belong to the organization. A pagination cursor is the value your client keeps in order to continue through paged results, and in Claude's Compliance API it is scoped to the organization rather than to the key. A cursor you stored before rotating your key therefore stays valid afterward. If a collector was partway through the Activity Feed when you replaced its Compliance Access Key, it can send the saved cursor with the new key and continue, with no need to clear its state or page through from the start.